**How does threat modeling figure in Anthropic's Level 2 security workshop? Do we write one from a blank page?**

You begin with one already in hand. In the threat-model exercise of Anthropic's "Claude for Security Leaders, Level 2" workshop, the goal is to make the threat model drive the scan. Attendees start from a threat model for the workshop's practice app and correct what it gets wrong about trust. They then see, in a demo, what a rescan changes. The work is therefore editing an existing model and watching the effect on the scan, and the rescan itself is shown as a demonstration.